**Is the AWS CLI mandatory for Claude in Amazon Bedrock?**

*My laptop is locked down and installing the AWS CLI means filing a ticket. Am I blocked until that's approved?*

No. Installing and configuring the AWS CLI is optional for Claude in Amazon Bedrock (the Messages API on the `bedrock-mantle` endpoint); its role is to help with credential management. The prerequisite you can't skip is an AWS account in which Amazon Bedrock model access has been enabled for the specific Claude models you plan to use. If you intend to call Claude Sonnet 5, for example, confirm on the Amazon Bedrock model access page in the AWS console that it is enabled for your account.